**What are the ways to customize Claude, and how do they differ?**

Claude can be customized with MCP connectors, skills, and plugins, and each does a different job. An MCP connector gives Claude access to a tool or data source. A skill teaches Claude how to do a task the way you or your team does it. A plugin is a package: it bundles skills, MCP connectors, commands, and agents into one unit that you install once and can share with other people. A quick way to sort your need is to ask what is missing. If Claude can't reach something, add a connector. If Claude needs your method for a task, add a skill. If you want several of these set up together, add a plugin.